**Q: I'm new to Zoom's APIs. Is there a quick way to work out which OAuth flow my project needs?**

The `zoom-oauth` skill in the Zoom plugin for Claude (anthropics/knowledge-work-plugins) has a decision tree that takes at most two questions. The first is "What are you building?" Backend automation on your own account leads to the Account flow, Server-to-Server (S2S) OAuth. A chatbot only (Team Chat) leads to the Client flow. An app for other users or accounts leads to the second question, "Does device have a browser?" If it does not, as with a smart TV, the answer is the Device Flow. If it does, the answer is the User flow, which uses an authorization code.